An intern building an internal dashboard for a logistics firm has to show the state of one bulk job sent to Claude. He cannot work out where the job's identifier belongs, and has been guessing at query strings and request bodies. With the Claude API's Retrieve a Message Batch endpoint (beta reference), the identifier goes in the URL path. The endpoint has a single path parameter, `message_batch_id`, a string holding the ID of the Message Batch, and the route is `GET /v1/messages/batches/{message_batch_id}`. A batch ID looks like `msgbatch_013Zva2CMHLNnXjNJJKqJ2EF`, so his request becomes:

```bash
curl https://api.anthropic.com/v1/messages/batches/msgbatch_013Zva2CMHLNnXjNJJKqJ2EF \
    -H 'anthropic-version: 2026-10-21' \
    -H "Authorization: Bearer $ANTHROPIC_API_KEY"
```

The reply is a `BetaMessageBatch` object for that batch.